**Q: I'm tempted to set my workflow run's time limit to exactly how long the job usually takes. Good idea? And where do I set it?**

Leave more room than that. The recommended value is a few times longer than the work should take, and under 24 hours. For a job that normally needs about an hour, three or four hours would fit.

As for where, it goes in the system prompt. A dynamic workflow run in Claude Managed Agents (beta) has a 24-hour lifetime by default, and the agent, which writes the workflow, can set a shorter one. You ask for it in plain words, adjusting the duration to your job:

```text
Give the run a one-hour time limit.
```

That particular one-hour wording suits work expected to finish in a fraction of an hour.